RAG, short for retrieval-augmented generation, appears in Anthropic's customer support agent guide as an integration that a Claude chatbot might need. The reason is tied to product information. To describe something like electric vehicle coverage, Claude must have the necessary information in its context, and meeting that requirement might imply that a RAG integration is necessary. The guide presents it as a possibility to consider rather than something every support chatbot requires.